Running `ant apply` again is how the agent in the claude-quickstarts Docker self-hosted sandbox demo gets updated. The agent file, `agents/sandbox-demo.md`, has two editable parts: the YAML frontmatter, which is the agent's configuration, and the text below it, which is the system prompt. After an edit to either part, a repeat run of the command publishes a new version of the same agent.

```sh
ant apply .
```